# Operating the iOS Simulator pane by hand

The iOS Simulator pane in Claude Code Desktop, in public beta on macOS, streams a simulated iPhone or iPad beside the conversation. It accepts input as well as showing video, both while Claude works and between tasks. Clicking and dragging on the device screen produces taps and swipes.

Hardware buttons on an iPhone or iPad respond to the shortcuts used by Apple's Simulator app. Rotation and capture have shortcuts too, along with buttons in the pane.

| Action | Shortcut | Pane control |
|---|---|---|
| Home | **Cmd+Shift+H** | |
| Lock | **Cmd+L** | |
| Volume | **Cmd+Up Arrow**, **Cmd+Down Arrow** | |
| Rotate a quarter turn clockwise | **Cmd+Right Arrow** | Rotate button |
| Screenshot | **Cmd+S** | Capture button |
| Screen recording | **Cmd+R** | Capture button |

Screenshots and recordings are saved to the Desktop.

The device's name at the top of the pane is itself a control. Clicking it opens a list of simulators, each shown with its OS version and whether it is booted, and selecting one changes which device the pane displays. **Detach simulator** is reached the same way. Detaching ends the stream without shutting the device down and puts the pane back in its **Attach simulator** state, although Claude Code Desktop shuts down a simulator that it booted 10 minutes after it is detached.

Two display settings, **Frame rate** and **Resolution**, may be listed in the pane's **View** menu. Where they appear, they tune the video stream coming from the simulator, and lowering either one helps when the pane strains the Mac. They alter only how the pane shows the device; the app runs the same way at any setting.